So that an owner's report carries the same number their bookkeeper or controller sees, cash, revenue, and accounts receivable (AR) are taken from the connected accounting ledger as the system of record. It makes no difference whether that ledger is Zoho Books, Xero, QuickBooks, NetSuite, or MYOB: no product outranks another, and switching between them alters the tool names while leaving the metrics and sections as they are. This peer treatment of ledgers is how business-pulse, a skill in Anthropic's Small Business plugin, builds its pulse report.